Two skills in the Windsor.ai for Web Analytics plugin for Claude, `google-analytics-4` and `google-search-console`, analyze Google data through Windsor.ai. The `google-analytics-4` skill is for questions about Google Analytics 4 (GA4) website or app analytics, including sessions, users, new users, engagement and conversions/key events. The `google-search-console` skill is for a site's organic Google Search performance: clicks, impressions, CTR (click-through rate) and average position.